**Q: I was going to have Claude write a separate document explaining our workbook's formulas. Isn't that the cleanest way to do it?**

Cell comments inside the spreadsheet are the better choice. External documents get separated from the file and lost, while cell comments travel with the spreadsheet wherever it goes. Ask Claude to add comments explaining complex formulas directly in the file, so each explanation sits where you need it. In Claude Academy's inherited SaaS revenue model example, Claude added comments on undocumented patterns such as revenue averaging, Q1 slowdowns and CAC methodology, and also on the complex formulas it extended. Hovering over cells with red corners displays them.